**Q: Did Anthropic just make up its own list of "good AI habits" for the fluency study?**

Not by itself. The AI Fluency Index, an Anthropic Education Report published on February 23, 2026, relied on the 4D AI Fluency Framework to quantify fluency. Professors Rick Dakan and Joseph Feller developed that framework in collaboration with Anthropic.

The framework helped the researchers define 24 specific behaviors, which they took to exemplify safe and effective collaboration between humans and AI. The study of Claude.ai conversations then focused on 11 of those 24, the ones that can be observed directly when people interact with Claude.